`updated_at[gte]` is the filter that makes polling incremental in the Safety Cases API, a beta part of Anthropic's Compliance API. A Safety Case is a case that Anthropic sends an organization about flagged messages, for its team to investigate and answer. A request with this filter returns the Safety Cases that opened, closed, or got a Safety Notice (a message from Anthropic) since the given time. Omit the filter on the job's first run. After that, save the largest `updated_at` you have read and pass it as `updated_at[gte]` on the following run. Run the job regularly so that your team can respond promptly.